https://platform.claude.com/cookbook/latency-optimization-latency-optimization is the address of a published cookbook on the Claude Platform site, and its title is "Latency optimization on the Claude API". It serves as a reference for latency work, which means cutting the time that a Claude API workload takes per completed task. The words `latency-optimization` appear twice in the final path segment of the URL, after `/cookbook/`.